**Recovering from a failed mod reload**

When Claude Code can't load a change to a mod, the `reload failed` line ends with a reason, and that reason identifies what to repair. Make the correction and save it. The steps are the same whether or not the line adds `the previous version stays loaded`. Success is visible: once the mod has loaded, Claude Code shows a `reloaded` line.